Before recommending a recorded session to a client's rollout team, a management consultant checks whether it covers business results and practical rollout advice as well as product demos. The session in question is "AI agents in the Enterprise: Leadership lessons and demos from Box and Anthropic," a webinar from Anthropic and Box that is on demand on claude.com.

Its stated topics answer her check. They included the evolution of AI agents and their business impact, which speaks to the client's executives. They also included real-world implementation strategies and lessons learned, and best practices for enterprise deployment, both relevant to the team doing the rollout. These subjects sat alongside hands-on demos, and the session's stated aim was to show "how to drive real-world impact with AI agents." She can list those three topics in her recommendation.